`commandText` is an option of `SandboxManager.wrapWithSandbox` in the Anthropic Sandbox Runtime, passed alongside `commandId` (the per-invocation key for violations). It holds the command an invocation represents when that differs from the string actually executed, as when the caller wraps an assembled `source <snapshot> && eval '<cmd>'`. `ignoreViolations` command patterns match against `commandText`, and each violation reports it as its `command`.

```typescript
const wrapped = await SandboxManager.wrapWithSandbox(
  assembledCommand, // what actually runs
  undefined,
  undefined,
  undefined,
  { commandId: invocationId, commandText: rawCommand },
)
```